**`@claude review` comments: requirements in Code Review for Claude Code**

An `@claude review` comment triggers Code Review for Claude Code only when four conditions hold:

- It is a top-level comment on the GitHub pull request (PR), not an inline comment on a diff line.
- `@claude review` is at the start of the comment.
- The commenter has write access to the repository.
- The PR is open and not a draft.

If a review is already running, the request is queued until the in-progress review completes. The feature requires a Team or Enterprise plan without zero data retention.